**Briefing: Infrastructure Controls in the Resend Connector**

**What it is.** The Resend connector in the Claude marketplace is an MCP server, a single integration between an AI agent and Resend's email platform. Resend's listing says that it gives the agent native access to the full platform and that all aspects of email infrastructure can be managed in natural language. This briefing covers the parts concerned with setup and monitoring rather than message content.

**Sender domains.** An agent using the connector can create, list, get, update, remove and verify the domains that mail is sent from. It can configure three things on a domain: tracking, TLS, and sending/receiving capabilities. Domain claims are handled too, with two operations, create and verify.

**API keys.** Three operations apply to Resend API keys: creating them, listing them and removing them. The listing names no get or update operation for keys.

**Webhooks.** Webhooks deliver event notifications. The connector offers five operations on them: create, list, get, update and remove.

**Logs.** Resend API request logs can be listed and inspected through the connector, and inspection includes the full request body and the full response body.

**In practice.** A developer setting up Resend could ask the agent to create a sender domain and verify it, create an API key, and add a webhook for event notifications. The developer could later ask the agent to open the request logs to see what was sent to the API and what came back.